**Can Claude tell me what the Sonnet 5.6 upgrade would break before I touch anything?**

*I inherited a project that calls Claude Sonnet 5.5. I'd like a list of problems first, with no automatic edits.*

Yes. Give Claude this command:

```text
/claude-api list what breaks moving to claude-sonnet-5-6. Don’t edit code.
```

It asks Claude to check what would break in a move to Claude Sonnet 5.6, and the last sentence tells it to leave your code alone. Known breaking changes to compare against include the rejected `thinking: {"type": "between_tools"}` setting, the rejected `computer_20251124` tool, and nonstandard schema keywords such as `nullable` in structured outputs or strict tool use. If you use a cloud platform, check its model ID and setup first.